**My plan for an erasure request from someone who keeps their subscription: delete their Claude Platform user profile now, make a fresh one afterward. Fine?**

Reverse it. For an end customer who stays with you after asking for erasure, the old user profile (their `uprof_` record) goes last:

1. Create a new user profile.
2. Switch the customer's requests to the new profile's ID.
3. Delete the old one with `DELETE /v1/user_profiles/{id}`.

Two checks come before step 1. If you offer this customer zero data retention (ZDR), first read Anthropic's rules for replacing a user profile. And find out whether the old profile is attached to a workspace, since the API answers the delete with a `400` until that workspace is archived. The delete can't be undone.